**Installation settings let me hide organization plugins. Same trick for plugins in a member's personal marketplace in Claude Enterprise?**

No. Installation settings control organization-owned plugins, and the Claude Enterprise Plugins API offers no reversible way to withhold a plugin that a member owns. Its shares are read-only through the API as well. The only way to withhold it there is to delete it with `DELETE /v1/organizations/plugins/{plugin_id}` (scope `write:plugins`), and that works only when the plugin's marketplace is `manual`; a Git-synchronized marketplace returns `400`. Think before you do it: the delete is permanent, removes every version, withdraws the shares, and takes the plugin away from its owner too.